Private parties selling a used vehicle to another consumer can get a listing description written automatically by Claude. Two inputs feed the description, namely what the seller provides and verified vehicle data, and people still review and edit the text so that quality and accuracy are ensured. According to Anthropic's case study, Cox Automotive offers this in Autotrader Private Seller Exchange, abbreviated PSX.